# Troubleshooting: an email draft from Claude won't open or insert in Outlook

**Applies to:** Claude for M365 in Outlook.

An administrator looking into draft problems should know which details the add-in reports. They are labels on metrics, the counts that the add-in sends to Anthropic, and most are absent from usage events and traces.

**The user pressed Open and nothing opened.** The metric counting that press can name which part the add-in counts as over Outlook's limits. The value comes from a fixed set covering the subject, the number of recipients, a single recipient's name or address, and the draft's HTML. Usage events and traces omit this label.

**The draft was one Claude saved in the mailbox, and Outlook refused to open it.** The add-in then asks Microsoft Graph whether the draft still exists. The answer is reported in one of two ways:

- Graph says the draft is gone: the metric and usage events both record that.
- Graph doesn't say so: the metric alone records whether Graph confirmed the draft exists or the add-in couldn't find out. Usage events and traces leave this out.

**The user pressed Insert.** The metric for the press describes how the draft went into the open email, using fixed values:

- whether the email being written is HTML or plain text, or that Outlook didn't say;
- which Office call placed the text, or was refused;
- in broad ranges, how long before the press Outlook last reported that another item was open, or that it hasn't reported one since the add-in loaded;
- in classic Outlook for Windows only, the range of builds that Office's build number falls in.

Usage events and traces don't carry the Insert labels, although they do include Office's version.